Events in `initial_events`, the list supplied when creating a Claude Managed Agents (beta) session, are each validated and persisted before the create response returns. This happens in list order, and every event gets a server-assigned ID. The result is exactly what posting the events to the send events endpoint immediately after creation would produce. That endpoint's per-event content rules apply too, and a `user.define_outcome` event is accepted under the same conditions as on an existing session.